# Troubleshooting: Send test reports a failed delivery to an OpenTelemetry Collector

**Situation.** You added an OpenTelemetry destination for the Claude API, the setting that gives the API an OTLP endpoint and credentials for span export. The destination points at your own OpenTelemetry Collector. After you click **Send test** on the destination's page in the Claude Console, the message describes a failed delivery, and no `anthropic.test` span shows up. Read that message first, then compare your setup with the requirements below.

**Port and protocol.** The Claude API needs an OTLP/HTTP endpoint at an HTTPS URL on port 443, and that endpoint has to accept protobuf encoding. The OTLP/HTTP receiver of an OpenTelemetry Collector uses port 4318 by default. Either configure the receiver to accept HTTPS on port 443, or run a load balancer or reverse proxy in front of it.

**Base URL.** The **OTLP endpoint URL** field takes the base HTTPS URL and needs a hostname, not an IP address. A path prefix is fine, as in `https://gateway.example.com/otlp`. Leave off `/v1/traces`, since the API appends that part itself.

**Nonstandard path.** If traces are received somewhere other than the base URL plus `/v1/traces`, enter the full address in **Traces endpoint URL**, found under **Advanced** in the **Traces** section. Its host must match the host of the OTLP endpoint URL.

**Credentials.** The API sends the **Request headers** with each request, and credentials go only in header values. The Console doesn't show those values after you save, so you can't read the saved key there to compare it.

After a fix, click **Send test** again and look for `anthropic.test` in your observability platform.